**Read timeout, and no second request in my traces**

*The Python Linked billing refresher is supposed to resend once after a lost response. Mine timed out waiting and never resent. Broken?*

That is the intended path. The sample (Claude Platform OAuth, beta) sends a customer's refresh token at most twice per call, using the identical request, and the second send is allowed only within 4 seconds of the first:

```python
if lost:
    if time.monotonic() - started > SECOND_REQUEST_DEADLINE_SECONDS:
        raise hold_error(connection_id, "A refresh got no usable answer.")
```

`SECOND_REQUEST_DEADLINE_SECONDS` is 4 and the read timeout is 10 seconds. By the time a read times out, the deadline has passed, so the call raises `RefreshOnHoldError`, which means the token must not be sent again. The first request might still be running on `auth.claude.com`. Don't add retries around the call, because a late retry ends the customer's link.